**Allowing members to run their own local MCP servers**

A member of a Claude for Government organization who wants to register a personal local MCP server in Claude Desktop, through **Settings** and then **Developer**, cannot do so by default. Such servers execute with the user's own account, outside the sandbox virtual machine and outside the Code session sandbox too. The control that permits or prevents it sits on the Config page and is named **Let members add their own connectors**; it is off until someone enables it.